**Why session start work belongs in one mod hook**

A Claude Code mod with two jobs to do when a session begins should do both inside the same handler function. A mod may register an event only once for each matcher (the filter passed to `on`), so splitting the jobs as in this JavaScript, where `first` and `second` are handler functions, keeps the module from loading:

```javascript
on('session.start', first)
on('session.start', second)
```

Claude Code reports the failure as `on("session.start") is registered twice without a matcher`.